**Is it true that nearly everyone at Alter Domus uses its DomusAI tool? What do they use it for?**

It is true according to Anthropic's case study, which reported that DomusAI reached 95% of Alter Domus employees, 51% of them daily. DomusAI is the fund administrator's internal AI assistant, built with Claude, and every employee can use it. Staff use it to search the company's trusted knowledge, to draft and review documents, and to get answers to policy, reconciliation and process questions. They do this against their own documents and inside the guardrails of the company's governed AI platform, which runs on Amazon Bedrock.